Short on time, a new IT manager copied a sample lockdown policy for Claude Code and pushed it unchanged to every team. By afternoon the documentation team complained that Claude could no longer fetch web pages. The cause was in the sample's deny rules:

```json
{
  "permissions": {
    "deny": [
      "Read(.env*)", "Read(./secrets/**)",
      "WebFetch", "Bash(curl *)", "Bash(wget *)"
    ]
  }
}
```

These rules block the WebFetch tool and the usual `curl` and `wget` commands, and they stop Claude's file tools from reading the project's `.env` files and `./secrets` folder.

A sample file of Claude Code managed settings, the admin-owned policy, is a starting point to customize for one's own environment. Each deny rule removes some capability, and the right balance depends on the data classification of the repo. The manager should weigh each rule against the repos it will govern before keeping it.